Under the Configuration Interaction Audit in the Claude Security plugin for Claude Code, a combination that looks exploitable in deployed software is flagged to the user immediately and its details are treated as sensitive. Claude is told to leave all reporting to the user, coordinated disclosure included. Contacting upstream, filing a report or publishing anything externally is likewise the user's action. The audit's completion checklist requires that no network access occurred.